**Q: If I run the policy-starter skill from Anthropic's claude-for-legal repository, it just spits out a complete AI usage policy straight away, right?**

No. The policy-starter skill, part of the ai-governance-legal plugin in Anthropic's claude-for-legal GitHub repository, tells Claude to run a scope interview before it drafts anything. Claude asks which sections the AI usage policy should cover and presents the possible sections as a checklist. You pick, and Claude builds what you picked. The skill's instruction on this point is short: "Do not pre-decide." Its stated reasoning is that a policy that tries to cover everything covers nothing. You start the interview with the skill's command, optionally adding a scope hint:

```
/ai-governance-legal:policy-starter "we need an AI policy for our 30-lawyer firm"
```